**Which query tells me that output copying finished?**

*Just the logic, please, no particular language. Self-hosted Claude Managed Agents, agent's turn already over.*

List the session's events with three settings: the types `user.tool_result` and `session.files_synced`, descending order (`order="desc"`), and one result (`limit=1`). Send the betas `managed-agents-2026-04-01` and `self-hosted-files-2026-12-09`.

If the single event that comes back is `session.files_synced`, your server has finished copying that turn's outputs. If it's still the last tool result, repeat the request.

Stop after a time limit, such as 5 minutes. The server sends no sync event when a turn changed no outputs, so an unlimited loop could wait forever. File events are in preview and subject to change.